Trying out commodity prices in Claude without first getting an API key is possible through the demo mode of one marketplace plugin, which runs right away but restricts the user to a limited set of commodities. Full access, its listing says, comes with an API key that is free and is obtained from oilpriceapi.com. The plugin that works this way is OilPriceAPI, an energy commodity MCP server listed on claude.com.